A request that is still running after many minutes, or an autonomous run that stretches over hours, fits the default behavior of Claude Fable 5. Many-minute requests occur on hard tasks at higher effort settings (effort governs the balance of intelligence, latency, and cost), particularly where the model must collect context, build something, and verify its own work. Among the changes teams meet when adapting to Claude Fable 5, these longer turns rank with the biggest.